Cyclists planning tours with a route assistant on Claude Opus 5.5 often wander into questions about gear or cafés. Its developer drops Claude's reasoning for those side topics, keeps the rest, and finds that the replayed reasoning no longer verifies.

Preserved thinking on the Claude API links reasoning together: each `thinking` block's `signature` records the previous thinking block. Sending back only some of them is possible, provided they form a contiguous window of the original sequence.

- Blocks 3, 4 and 5 out of five: dropped from the front, contiguous.
- Blocks 1, 2 and 3: dropped from the back, contiguous.
- Blocks 1, 2, 4 and 5: a gap in the middle, which fails.

With the rest of the conversation intact, removing a middle block or re-ordering blocks fails the chain check with kind `predecessor_missing` or `predecessor_reordered`. The route assistant should trim from one end and ignore topic.